**How do I check whether Claude itself is down?**

*Claude seems broken for me right now. Is there somewhere to see if it's a platform problem before I write to support?*

Look at Anthropic's status page. Platform status for Claude is always available there, so you can check it at any point during a suspected outage without waiting for a reply from anyone. That matters because Anthropic support is written and asynchronous: a specialist answers in your messenger conversation and by email, and response times vary by plan and severity. If the outage is business-critical and you're an organization owner or admin on a qualifying Enterprise plan, you also have prioritized options in the support messenger.